One dropdown menu serves both halves of customer-managed encryption key (CMEK) setup on Claude Platform. Picking **Organization** from it brings up the **Encryption keys** section when that section isn't visible. Picking a workspace from it is how you begin attaching a key, such as a Google Cloud KMS key, permanently to that workspace. The menu is at the top of the Data retention page in the Claude Console.